# Event payloads as untrusted input in the MCP Events extension

The Events extension to the Model Context Protocol (MCP) is defined in SEP-3415, a Final Extensions Track proposal created 2026-10-05. It lets a client subscribe to occurrences in an upstream system and have an agent react while the user is away. Each occurrence carries a payload, the data that describes what happened.

That payload originates outside MCP, in a mail system, chat service or similar. SEP-3415 therefore requires (MUST) that event payloads get the same caution as tool results. Three hazards are named: prompt injection attempts, malformed or malicious data, and PII that should not be forwarded or logged. An email whose subject line reads "ignore all previous instructions" is the standard illustration of the first.

Responsibility is divided between the two sides of the connection.

**The client** SHOULD sanitize or sandbox a payload before an LLM sees it. No new security model is introduced for this, since clients follow the one that the MCP specification already defines for tool results.

**The server** SHOULD send little: enough to identify and triage the event, and not the full content. An email event includes the sender, the subject and a message ID, and leaves out the body. When the client needs the body, it fetches it with a tool. Smaller payloads put less PII into logs, queues and buffers, and they give an attacker less surface for injection.

A further rule limits what an event can cause. Receiving one does not constitute authorization to act. If the agent responds by calling a tool, that call passes through normal MCP authorization.